**Which claim should a deny rule key on to block one agent? Our service verifies agent tokens from self-hosted Claude Managed Agents, and we're leaving 0.17.0.**

Use `agent_id`. If your service trusts several issuers, match on `iss` too.

Avoid `sub` here. When you upgrade from 0.17.0 or earlier, the `sub` claim has a different format in the new release, and a deny rule written for the old format silently stops applying. The new value ends with:

```text
/issuers/<tenant>/agent/<agent-id>
```

`<tenant>` is normally `default`. If a rule has no choice but to use `sub`, write it to match both the value it sees today and the new format.